**Q: One of our internal services takes its API key in a custom header. Does Claude Code's self-hosted Agent Proxy hide that from Anthropic?**

Not by default if the session sends that header. Before forwarding a request, the proxy sends Anthropic a check, which is a description of the request. A check has details such as method, host, and path, and by default it also has the query string and header values. That includes cookies and API keys in headers other than `Authorization`.

The value of `Authorization` is omitted. For that header, and for headers you have the proxy strip, Anthropic gets only the names. Today, checks don't include request or response bodies.